**`initial_events` in the `anthropic_beta_deployment` data source**

`initial_events` is a read-only attributes list on the `anthropic_beta_deployment` data source of the Anthropic Terraform provider (`anthropics/anthropic`, in public beta). A deployment is a configured instance of an agent, and this list holds the events sent to each of its sessions immediately after creation. The nested schema has three attributes, all read-only: `system_message`, `user_define_outcome` and `user_message`.

```text
initial_events.system_message
initial_events.user_define_outcome
initial_events.user_message
```